A sales manager has waited two days for the company's only attorney to answer what seemed like a simple question, and asks why it takes so long. Anthropic's case study on GC AI describes this as a persistent ratio problem for in-house legal teams at midsize and enterprise companies: each lawyer supports dozens of internal stakeholders, all with competing deadlines. Even straightforward questions can require hours of research and writing before the lawyer has a useful answer. GC AI, a Claude-powered platform for researching legal questions, reviewing contracts and drafting documents, is built for these in-house teams. The case study gives one example of the scale involved: at one company, a solo lawyer using GC AI supports $8 billion in revenue.